Thirteen thousand requests per minute is the Claude API ceiling for Claude Opus 5.6/5.5, Sonnet 5.6/5.5, Haiku 5.5, Fable 5.2, and the Fable 5.1/Fable 5 group at one usage tier, while Opus 5, Opus 4.x, Sonnet 5, Sonnet 4.6, and Haiku 4.5 get 10,000. The Opus, Sonnet, and Haiku entries each allow 10,000,000 input and 2,000,000 output tokens per minute. The two Fable entries each allow 4,000,000 input and 800,000 output tokens. The tier with these standard limits is Scale.